# Decision Guide: Can This Headline Number Be Trusted?

The questions below come from the eval health audit checklist (`references/audit.md`) in the eval-audit-and-sweep skill, published with Anthropic's "Picking the Right Model" workshop in the cwc-workshops GitHub repository. They help decide whether an eval's summary score supports a model comparison.

**What behaviour does the number summarise?** If it stands for typical-case quality, an average of per-item scores is the right default. If it covers something rare or high-stakes, such as safety violations, data deletion or irreversible actions, consider a worst-case or fail-on-any-occurrence aggregate, because many easy cases dilute a mean.

**Did the same grader produce both scores being compared?** Results from before and after a grader change are not comparable. The grader prompt, rubric and normalisation code should be versioned with the task set, and every point on a trend over time should record its grader version.

**If a model does the grading, does it agree with people?** Look for validation on an independently human-labelled sample, where a few dozen examples usually suffices. Agreement well below ~90% on clear-cut cases usually means the judge prompt needs another iteration first.

**How serious is each flaw found?** The checklist has Claude sort findings into two groups and lead with the first.

- *Likely to make the numbers actively misleading:* infra errors scored as model failures, "no answer" conflated with "negative answer," ground truth the agent can reach, a non-deterministic judge, and retries folded into latency.
- *Adds noise or limits generality without flipping conclusions:* a smallish dataset, a missing human baseline, or a saturated item or two.